# Design note: where `/ship` hands git steps back to our team

Our team uses the Claude Code command `/ship`, which opens a pull request, has Claude review the change, and continues on the pull request from the session. The continuing work is called a watch. This note records the cases that we handle by hand.

**Deny rules.** A deny rule like `Bash(git push *)` can block the commit, the push, or opening the pull request. A developer can take those steps manually if the person who set the rule agrees. That alone isn't enough for a watch, which needs both `git commit` and `git push`. A rule against either has to be removed before the next `/ship` run.

**Configuration changes.** Editing a file that configures git, CI, or a coding agent, `.gitignore` for example, leads to `Your work changes files that can run code or set rules elsewhere`. The author commits that work on a branch other than the default branch.

**Unfinished git operations.** `/ship` needs a branch that it can commit to and push. From detached HEAD we check out a branch, and mid-rebase we finish the rebase. On `A merge, rebase or similar is unfinished here` we finish or abort, and aborting can discard work.

**Follow-up work on an open pull request.** `/ship didn't commit your uncommitted work` means that newer work stayed off the pull request. A merge or cherry-pick in progress, auto-merge, and a public repository are among the causes. When the message supplies a `git push` line, we commit and run it. Otherwise we run `/ship` again when the message says to. A review covers the uncommitted work only if no watch can start. In the other case it doesn't, and unpushed commits can go up with Claude's next push.